**Q: I'd like to gather paperwork before I run the ip-legal cold-start interview. What will it ask for, and how do I hand it over?**

Part 3 of the interview in Anthropic's claude-for-legal ip-legal plugin, "Practice documents" (1-2 minutes), comes before the enforcement and approval questions and names six documents:

- a portfolio list
- brand guidelines
- a cease-and-desist template
- an enforcement playbook
- an open source (OSS) policy
- the IP clauses of a standard agreement (your in-licensing, out-licensing or assignment template)

You can paste the contents, share file paths, or point to Drive links. None is mandatory. The prompt says: "Share whatever you have. Skip what you don't."